A developer on Amazon Bedrock (bedrock-runtime) who wants to answer a slow Claude tool call now and send its result later has to use InvokeModel, because Converse doesn't support it, and AWS GovCloud doesn't offer it. The same Messages API capability is stable on Microsoft Foundry, Claude Models on Google Cloud (Google managed and Anthropic managed), Claude Platform on AWS, Amazon Bedrock, and the Claude API, each with its own list of models. Its name is async tools.